# Assembling a system prompt for a website builder on Claude Sonnet 5

A conversational website builder needs a voice for its writing and a method for its designs. On Claude Sonnet 5, both can be set in the system prompt, in three parts.

**Part 1: voice.** Long-form prose style might shift when a product moves to Claude Sonnet 5, so re-evaluate an existing style prompt against the new baseline. For a warm or conversational builder, add:

```text
Use a warm, collaborative tone. Acknowledge the user's framing before answering.
```

**Part 2: a proposal step.** Claude Sonnet 5 does not accept `temperature`, so the recommended way to obtain meaningfully different design directions across runs is to have the model offer options first. This breaks its default visual style and hands control to the user:

```text
Before building, propose 4 distinct visual directions tailored to this brief (each as: bg hex / accent hex / typeface, plus a one-line rationale). Ask the user to pick one, then implement only that direction.
```

**Part 3: an aesthetics directive.** Users call generic AI-looking design "AI slop." A short block in `<frontend_aesthetics>` tags steers Claude Sonnet 5 away from it and works well together with the proposal step. The block should forbid overused fonts (Inter, Roboto, Arial, system fonts), cliched color schemes (purple gradients on white or dark backgrounds in particular), predictable layouts and component patterns, and cookie-cutter design. It should request unique fonts, cohesive colors and themes, and animations for effects and micro-interactions. The frontend-design skill covers the topic more fully and is available at https://github.com/anthropics/claude-code/blob/main/plugins/frontend-design/skills/frontend-design/SKILL.md.